**Porting an agent that uses async tools from hosted Claude Managed Agents to our own server. What changes?**

The calling pattern changes. On a self-hosted server, an agent with async tools makes each call itself. It doesn't write a script to make those calls, so review anything in your application that assumes a script.

Check your inference setup too. If the server sends model calls through a model gateway, or uses Amazon Bedrock in AWS GovCloud, create sessions without async tools.

One related detail: a self-hosted server normally returns a `400` error when a `user.tool_confirmation` event is sent together with another confirmation, a message, or a tool result, but that limit doesn't apply to sessions with async tools.